A custom output style in Claude Code is a set of instructions that you write yourself to set Claude's role, tone, and response format for a session. Because it controls the role, a custom style can turn Claude into something other than a software engineer. A writing assistant and a data analyst are two examples of roles that a custom style can give Claude.